# Annotated trace: the `messages` list during a two-tool Claude agent run

Suppose a Python agent on the Claude API uses `claude-opus-5-6` and passes two definitions in one `tools` array: `create_calendar_event` (required `title`, `start` and `end`) and `list_calendar_events` (a required `date` string with format `date`). Each definition has a `name`, a `description` and an `input_schema`. The listing tool lets Claude inspect the schedule before it books anything.

The user asks: "See what I have on March 30 and March 31, 2026, then book a one-hour review in a free slot." One possible run grows a single `messages` list as follows.

| Index | Role | Content |
|---|---|---|
| 0 | user | The request text |
| 1 | assistant | `response.content` with two `list_calendar_events` calls |
| 2 | user | Two `tool_result` blocks, one per call |
| 3 | assistant | `response.content` with one `create_calendar_event` call |
| 4 | user | One `tool_result` block |

Entries arrive in pairs. Each pass through the loop adds `{"role": "assistant", "content": response.content}`, which is Claude's full response, and then a user message containing the results. A result has this shape, where `block` is the `tool_use` block (Claude's tool request) being answered:

```python
{"type": "tool_result", "tool_use_id": block.id, "content": json.dumps(result)}
```

Index 2 shows the rule for multiple calls. Both lookups are executed, and both results travel in the same user message, each tied to its own call through `tool_use_id`.

Nothing is rebuilt along the way. The third request sends indexes 0 through 4, so Claude sees the earlier lookups as well as the booking confirmation.

When a response comes back with a `stop_reason` other than `"tool_use"`, the loop exits and the code scans that response for the answer:

```python
final_text = next(block for block in response.content if block.type == "text")
print(final_text.text)
```